A senior reviewer at a private equity firm inherits a valuation sheet from a colleague who has left. Dozens of cells hold typed-in numbers, and nobody can say which came from filings and which were guesses.

The formatting checklist of the comps-analysis skill, in Anthropic's financial-services GitHub repository, addresses this problem for the comparable company analyses that the skill teaches Claude to build. Every hard-coded input cell, meaning a number typed in rather than calculated, should carry a comment with either its exact data source or an explanation of the assumption. The skill's examples include "FactSet consensus estimate as of 2024-10-02" for a sourced figure and "Assumed 15% EBITDA margin based on peer median, company does not disclose" for an assumption. Hyperlinks should be added to cells where applicable, pointing to SEC filings, data provider pages or reports.

The skill explains that this enables audit trails, data verification, assumption transparency and future updates.